**`ANTHROPIC_API_KEY` and `ANTHROPIC_AUTH_TOKEN` in the probe**

`ANTHROPIC_API_KEY` and `ANTHROPIC_AUTH_TOKEN` are the two environment variables from which `drop_block_probe.py` takes credentials when it calls `/v1/messages` on the Claude API. The Python probe tests preserved thinking on models such as Claude Fable 5.2.

| Variable | Sent as |
|---|---|
| `ANTHROPIC_API_KEY` | `x-api-key` header |
| `ANTHROPIC_AUTH_TOKEN` | bearer token |

If both are present, the token is sent and the key is left out.